**Someone mentioned the Cyber Verification Program in standup. What is it, and what would it take for it to cover the Claude calls we make from our Google Cloud project?**

It's one of Anthropic's programs that give approved organizations more access. Three conditions matter for your project. First, your organization needs approval for the program itself. Second, the organization links the Google Cloud project, which proves to Anthropic that you administer it and lets your programs apply there. Linking doesn't replace approval. Third, the platform where you call Claude has to offer the program, because a link can't make it work on one that doesn't. The Claude Help Center lists the platforms that offer it. After approval, you also turn on the program's access levels for the linked project.